A warehouse assistant built on Claude has an inventory lookup tool. During a long turn, the response pauses with one lookup call fully written. The agent loop normally answers every tool call with a result, so the developer asks what to send before continuing.

Under Resumable Messages (beta on the Claude API, header `resumption-2026-10-08`), a pause carries a resumption token of type `available` in `stop_details.resumption`, and the turn is still unfinished. A `tool_use` block, Claude's call to a client tool, may already be complete in `content`. When resuming, the application sends that complete `tool_use` block back without a `tool_result`. The block goes in the `assistant` message at the end of `messages` with the other complete blocks, and the token goes in `resumption.token`.

A response whose stop is `tool_use` is a different case: it has no `resumption` field at all.